**Timeline of one programmatic tool calling request (Claude API, Python SDK)**

This walkthrough follows a sales question from the first request to the final answer. The feature is programmatic tool calling, in which code written by Claude calls a developer's tool from a code execution container.

**Moment 1: the request.** Two entries go in `tools`: the code execution tool and the custom tool.

```python
client = anthropic.Anthropic()

response = client.messages.create(
    model="claude-opus-5-6",
    max_tokens=4096,
    messages=[{"role": "user", "content": "Which region sold more, West or East?"}],
    tools=[
        {"type": "code_execution_20260120", "name": "code_execution"},
        {
            "name": "query_database",
            "description": "Execute a SQL query against the sales database. Returns a list of rows as JSON objects.",
            "input_schema": {
                "type": "object",
                "properties": {"sql": {"type": "string", "description": "SQL query to execute"}},
                "required": ["sql"],
            },
            "allowed_callers": ["code_execution_20260120"],
        },
    ],
)
```

The `allowed_callers` line is the setting that opens `query_database` to calls from within code execution. The code execution tool version must be `code_execution_20260120` or later.

**Moment 2: the script.** Once claude-opus-5-6 determines that the tool is needed, it writes Python that calls the tool as a function. The script may hold several calls along with preprocessing and post-processing logic, and it runs in a sandboxed container.

**Moment 3: the pause.** Execution halts when the tool function is called. The response arrives with `stop_reason: "tool_use"`, a `container` ID, and a `tool_use` block for `query_database`. That block's `caller` field identifies the code execution run that made the call.

**Moment 4: your turn.** The client runs the query and returns the tool result. The script cannot finish until it does.

**Moment 5: the finish.** Execution resumes and pauses again at any later tool call. When all code has run, the model receives the final output and carries on with the task.